**Setting up the Skills cookbook**

The Skills cookbook in anthropics/claude-cookbooks, a set of Jupyter notebooks on Claude's Skills feature, is set up in three stages: create and activate a virtual environment, install the dependencies, and configure the API key.

```bash
python -m venv venv
source venv/bin/activate  # On Windows: venv\Scripts\activate
pip install -r requirements.txt
cp .env.example .env
# Edit .env and add your ANTHROPIC_API_KEY
jupyter notebook
```

The final command launches Jupyter. VSCode with the Jupyter extension is the alternative, provided that the venv kernel is selected.